**Reference: tools in the Moda plugin for Claude**

The Claude marketplace entry for the Moda plugin names 24 tools. Most of the names share a prefix, so they can be sorted into families.

| Family | Count | Tool names |
|---|---|---|
| Canvas | 12 | `canvas_apply_markup`, `canvas_create`, `canvas_delete`, `canvas_edit`, `canvas_edit_image`, `canvas_import_pages`, `canvas_list`, `canvas_read`, `canvas_screenshot`, `canvas_search`, `canvas_share`, `canvas_update` |
| Brand | 4 | `brand_create`, `brand_list`, `brand_show`, `brand_update` |
| Drive | 3 | `drive_delete`, `drive_organize`, `drive_tree` |
| Edit | 2 | `edit_apply`, `edit_read` |
| No shared prefix | 3 | `ask_expert`, `export`, `file_list` |

Half of the named tools belong to the canvas family. The canvas is also the center of Moda's description of itself: the company says that its plugin gives Claude a real design canvas on which to make presentations, sales collateral, and marketing assets.

The brand family matches a second part of that description. Moda says that the results are on-brand, and that their text and layers are fully editable instead of being delivered as flat images or HTML.

Two naming details are easy to confuse. The word "edit" appears both inside the canvas family, in `canvas_edit` and `canvas_edit_image`, and as a prefix of its own, in `edit_apply` and `edit_read`. Likewise, three separate tools end in `_list`, namely `brand_list`, `canvas_list`, and `file_list`, while two end in `_delete`: `canvas_delete` and `drive_delete`.